**`attested_at`, `comment` and `attested_by`**

`attested_at`, `comment` and `attested_by` describe an attestation in the Claude Compliance API's security posture response. `attested_at` is a date-time. `comment` holds at most 2,000 characters from the last save, which can keep words that an earlier administrator wrote; it is null unless `comments_status` is `available`. `attested_by` has `type` `user_actor` and a `user_id` prefixed `user_`. It is null when `comments_status` is `not_permitted`, when showing who attested is not enabled for the organization, when the person's account has been deleted, or while Anthropic holds back who attested for every organization.